Priya maintains a payments service and has three unrelated chores waiting: a bug fix, a pull request review and a flaky test. She has been opening a terminal tab for each Claude Code conversation and scrolling through transcripts to see which one is stuck.

Agent view in Claude Code fits this work. It is one screen that shows which background sessions are running, which need input and which are done. Each background session is a full conversation that keeps running without a terminal attached. Priya opens the screen from her shell:

```bash
claude agents
```

Claude Code v2.1.139 introduced agent view as a research preview, so she needs that version or a later one. It remains in research preview, and its interface and keyboard shortcuts may change.